`client.beta().messages().batches()` manages message batches in the beta part of the Anthropic Rust SDK. Its `create`, `retrieve` and `cancel` methods each return a `BetaMessageBatch` when awaited. `list` returns `Page<BetaMessageBatch>`, a page of batches, and `delete` returns `BetaDeletedMessageBatch`. The params type and endpoint of each method are:

```text
create(BatchCreateParams)      POST   /v1/messages/batches
retrieve(BatchRetrieveParams)  GET    /v1/messages/batches/{message_batch_id}
cancel(BatchCancelParams)      POST   /v1/messages/batches/{message_batch_id}/cancel
list(BatchListParams)          GET    /v1/messages/batches
delete(BatchDeleteParams)      DELETE /v1/messages/batches/{message_batch_id}
```